**Replacing a hand-written continuation loop**

A software-localization agent checks thousands of interface strings using the Claude SDK's tool runner, the helper that drives a tool-calling loop. Big jobs stop before they finish, so the team wrapped the runner in its own code to restart them.

The SDK supports Resumable Messages, a beta feature (header `resumption-2026-10-08`) that continues a paused turn with a token. The `resumption` parameter is accepted in the SDK's beta Messages methods, so those are the methods to call.

What happens next depends on automatic resuming. Without it, a tool runner stops at `max_tokens` or the server timeout. With it, the tool runner and the thread helper resume the turn themselves. The caller can still get an unfinished turn when its limit is reached or no token comes back, and automatic resuming doesn't work with the fallback middleware.